**The `--add-dir` trust prompt in Claude Code 2.1.336**

The `--add-dir` trust prompt appears at startup and asks about a directory being added to a Claude Code session. Version 2.1.336 changed what answering No does: in most cases the session now starts without that directory, where previously Claude Code exited. Pressing Esc at the prompt was not changed, and it still exits.